Developers choosing how to authenticate a Zoom REST API integration should pick Server-to-Server OAuth over a JWT (JSON Web Token) app, since that Marketplace app type is deprecated. The word JWT can mislead here. Only the app type is affected, and JWT token signatures fall outside the deprecation. This distinction is the first of the key learnings in `build-zoom-rest-api-app`, the REST API reference skill of the partner-built Zoom plugin in the `anthropics/knowledge-work-plugins` repository.